Planning a credential swap, an engineer at a ski-resort lift-ticket app intends to run everything with his organization-scoped personal key: create a staging workspace, add two members, and replace the credentials that Claude's telemetry exports use to reach the company's monitoring tool.

The Anthropic Terraform provider on the Claude API handles these tasks differently. An organization-scoped personal or service account key manages workspaces only if its user or service account has the admin organization role. For changes to workspace members, external keys or OpenTelemetry destinations (`anthropic_telemetry_destination`), the provider block should get a credential with `org:admin` instead.

The telemetry step carries the real risk. If an apply replaces a destination's credentials and the API refuses the key, the destination keeps the old credentials. Its exports stop once the observability platform revokes them, so he should run this apply with an `org:admin` credential.